A beta or research preview feature can stop working in a Claude Enterprise organization that encrypts data with its own key, and the feature's data might not be under that key at all. A feature's absence from Anthropic's list of disabled or changed features doesn't settle the question, because the list is incomplete by its own statement. Teams should go through it together ahead of setting up customer-managed encryption keys (CMEK).